**Create request, continue request: which one declares the wait tool for async tools, and what does a late fix cost?**

The create request declares it. A message thread in the Claude Messages API starts with one create request, and every request after it is a continue request. Continue requests can't send `tools`, so they have no way to add the wait tool. If you left it out, the fix is to replay the conversation in a new create request that declares it. The cost is that `tools` has changed, and on some models you then leave out the `thinking` blocks from the replayed conversation. Adding the wait tool also invalidates the prompt cache, which is another reason to declare it on the first request.